A data engineer added several custom labels to Claude Code's telemetry through `OTEL_RESOURCE_ATTRIBUTES`. Now every metric data point carries all of them, and her time series count has grown more than she wants.

That is the default behavior. Claude Code's `OTEL_METRICS_INCLUDE_RESOURCE_ATTRIBUTES` environment variable defaults to `true`, which includes the keys from `OTEL_RESOURCE_ATTRIBUTES` as attributes on metric datapoints and on events. It belongs to the group of variables that manage cardinality in the OpenTelemetry export.

To leave those keys off, she sets it to `false` before starting Claude Code:

```bash
export OTEL_METRICS_INCLUDE_RESOURCE_ATTRIBUTES=false
claude
```

The setting removes the keys from event attributes as well as from metric datapoints. A team that filters metrics by those custom keys should keep the default of `true`.